Tome evolved from presentation software toward sales enablement because of something it learned about its users. Sales and marketing teams used presentations heavily, but they spent even more time researching information for those decks than building them. Ves Stoyanov, Head of AI at Tome, explained in Anthropic's case study: "As we dug deeper into their needs, we realized they spend more time researching what to include in the presentation rather than making the presentation itself."